# Decision guide: which `anthropic_models` attribute to check

The `anthropic_models` data source in the Anthropic Terraform provider describes each Claude model in a list called `items`. The attribute to read depends on what the workload needs.

**If the input is long,** read `max_input_tokens`, the model's maximum input context window in tokens.

**If requests set a high `max_tokens` parameter,** read the item's `max_tokens`, which is the largest value that parameter can have for the model.

**If requests carry images or PDFs,** look at `capabilities.image_input` and `capabilities.pdf_input`, which say whether the model accepts those content blocks.

**If work goes through the Batch API,** check `capabilities.batch`. For citation generation, check `capabilities.citations`.

**If output must follow a fixed shape,** `capabilities.structured_outputs` covers structured output, JSON mode and strict tool schemas.

**If you configure reasoning or context,** three keys give more than a yes or no. `effort` reports effort (reasoning_effort) support with the available levels, `thinking` reports thinking capability with the supported type configurations, and `context_management` reports support with the available strategies.

**If you rely on web search or code execution,** read `capabilities.server_tools`. Its `supported` flag is true when the model supports at least one of the two server tools, so it does not prove that both are there. Even a supported tool can be rejected for your organization, as happens when an admin has turned web search off.

**If you use async tools,** read `capabilities.async_tools`. It covers the `wait_20261101` tool, a `tool_result` with `status` set to `running`, and later results for that same tool call. A model whose `supported` value is false answers a request that uses any of these with a 400.